Prompt cache behavior can change when content is cleared from a Claude API conversation's context. The clearing is driven by configurable thresholds, and a minimum-to-clear setting accompanies them. A developer tuning these values while watching the effect on caching is working with the feature named Context Editing, where what gets cleared is another detail to know.